**Is there an inactivity timeout on session event streams?**

*Experienced with streaming APIs, new to self-hosted Claude Managed Agents. Before I ship, what's the idle limit, and does a simple Python loop cope with it?*

Your server can close a session's event stream after 10 minutes with no events, and that can happen while the agent is still working. A closed stream therefore doesn't tell you that the turn is over.

A basic loop has no handling for this:

```python
with client.beta.sessions.events.stream(session_id) as stream:
    for event in stream:
        ...  # no reconnection happens here
```

Reconnection is logic that you add. When you design it, remember that a stream delivers only the events that come after it opens, so events sent between the close and the reopen won't arrive on the new stream. To check a session's status by hand, run `ant beta:sessions connect` with its ID.